**Q: We get a `400` saying a thinking block is `bound to a different conversation`, yet nobody switched conversations. Our gateway does adjust the system prompt and tool list on the way through. Could that be related?**

It could be the cause. That rejection comes from the API's preserved thinking check, which compares the current request with the request that produced the thinking. The check fails when `system`, `tools`, or earlier `messages` content differs between the two.

An LLM gateway between Claude Code and the API that rewrites any of that content can therefore trigger the rejection itself, so pass that content through unchanged. When the rejection does occur, Claude Code removes earlier thinking blocks, retries, and keeps them out of every later request, while new responses still include thinking.